# How to set up a weekly scheduled task in Claude Cowork

A scheduled task in Claude Cowork runs while nobody is watching it, so it deserves a careful rollout. The steps below use a task that should run every Friday.

**1. Make a folder for the job.** Create a dedicated working folder and move or copy in only the files that the task needs. Don't point Claude at Documents, Downloads or Desktop. Those catch-all folders expose everything you keep there, much as if a new colleague were free to go through all of your files.

**2. Start with a copy of the data.** New workflows get tested on copies. Duplicate the data and aim the first run of the Friday task at the duplicate, not at the live folder.

**3. State the bounds in the prompt.** Explicit limits narrow what Cowork does, and they give you a clear line for noticing when the work drifts. For example:

```text
Summarize the files in this folder.
Only the 3 most recently updated files in this folder.
Don't message anyone — draft only.
```

**4. Ask for drafts at first.** Because you aren't present during a scheduled run, prompt the task to prepare a draft for your review and not to send on your behalf. Keep it that way until you're confident that the task runs the way you need it to.

**5. Switch to the live folder.** Compare the test run's output with the bounds you wrote. Once you have seen the task behave against the copy, point it at the live folder.